For planning headcount, designing an organization or optimizing how teams are structured, Claude Cowork has a dedicated skill called /org-planning. It comes from the Human Resources plugin, the plugin aimed at people operations such as recruiting, onboarding, performance reviews, compensation analysis and policy guidance. A user gets the skill by adding that plugin, provided it is available to them where an admin manages plugins.